Half the stoppages on a continuous-improvement lead's monthly tally are filed under a catch-all bucket, and he wonders whether the tooling should just sort them into better categories for him. Anthropic's claude-for-manufacturing plugin takes the opposite approach in its downtime record contract, which defines the record that `breakdown-diagnosis` emits and `daily-production-report` consumes. Reason codes pass through without normalization. When they are inconsistent or heavily weighted to "Other", that is a coverage problem, and `daily-production-report` reports it as a finding. The producer is not supposed to clean it up quietly, because normalizing on emit would destroy the signal that the plant's coding is weak. A record with no `reason_code` at all gets the same handling: the report degrades, meaning it still goes ahead, and states the coverage problem.